Although SPIFFE IDs are URIs, Anthropic matches them as opaque text when deciding whether a workload's JWT-SVID token fits a Claude API federation rule. An exact ID such as `spiffe://prod.example.com/ns/inference/sa/worker` works against the `sub` claim, and so does a prefix ending in `*`; more complex patterns use a Common Expression Language (CEL) `condition`. The token's `aud` claim is matched too, against what spiffe-helper requests, such as `https://api.anthropic.com`. Both checks sit in the rule's `match` block, as `subject_prefix` and `audience`.